# Decision Guide: Picking a Tool Access Mode in Claude

Claude's **Tool access** setting controls how connectors (the services you have connected to Claude) are loaded into a conversation. Work through these questions to choose among Auto, Always available, and On demand.

**Are your conversations hitting length limits?**
Choose On demand. It is the recommended mode for that problem, and it is also well suited to large connector libraries of 10 or more.

**Does one specific connector have to work every time, without fail?**
Choose Always available, or set that connector's access individually. On demand handles most tasks well, since Claude searches for the connectors most relevant to your request, but a connector that must be present every time calls for one of these two options.

**How large is your collection, and how do you use it?**

| Situation | Recommended mode |
| --- | --- |
| Fewer than 10 connectors, all in frequent use | Always available |
| 10–30 tools, mixed usage | Auto |
| 30+ tools, or multiple connectors connected | On demand or Auto |

The first row has two conditions: the set is smaller than 10, and you use all of it frequently.

**Does none of this clearly describe you?**
Stay with Auto. In this mode Claude judges dynamically, from what you are working on, which connectors to bring in. It is the default and the best starting point for most users, and it is a recommended option in both of the larger rows of the table.